**`browser_toolset_20260801`**

`browser_toolset_20260801` is the `type` of the browser toolset in the beta Claude Messages API. One entry of this type in the request's `tools[]` array declares the browser tool family. The entry has no `name` field, which sets it apart from the bash and code execution entries. Its optional fields include `cache_control` and `configs`, the latter holding overrides for individual members of the family.

```json
"tools": [
  {"type": "browser_toolset_20260801"}
]
```